System messages support two append-only patterns on Claude Opus 5.6, and both keep prompt cache hits. To change instructions, append a `role: "system"` message, on a supported platform. To add or remove tools, do it in a system message; this is in beta and needs the beta header for the platform in use. Claude Opus 4.7, 4.6, 4.5, 4.1, and Claude Sonnet 5 don't support appended `role: "system"` messages, so code on those models adopts them at the time of the switch.